# Sample setup request to an end customer's cloud team (EFS on Amazon Bedrock)

A platform that serves Claude through Amazon Bedrock could send this message when an end customer chooses to hold its own storage for Enterprise Frontier Safeguards (EFS), which keeps retained prompts and responses in customer-controlled storage.

---

Hello,

Because your company will hold the S3 bucket and KMS key, your team creates them, using AWS's bucket and key instructions. We ask for four things.

**1. Region.** Please use the Region where we will create your Bedrock project.

**2. Source account.** Set `aws:SourceAccount` to our platform's AWS account ID in the bucket policy and again in the key policy. Your own account ID doesn't go there, even though you own both resources.

**3. Access for our AWS role.** We have to save your bucket on your project, and that step needs these permissions:

| Resource | Permissions |
| --- | --- |
| `amazon-bedrock-retention-storage-validation/*` only | `s3:GetObject`, `s3:PutObject` |
| The KMS key | `kms:GenerateDataKey`, `kms:Decrypt` |

**4. Notifications.** The holder of the bucket and key reviews Safety Cases, so that work goes to your reviewers. Configure S3 event notifications for both `review-cases/` and `review-notices/` so that none goes unnoticed.

Please also tell your reviewers what to expect. The transcripts you receive leave out our system prompt and our tool definitions. For that reason we keep your users' content out of the system prompt, where your reviewers would have no view of it.

Leave two settings off: an Object Lock default retention, and any bucket policy that denies uploads without an encryption header. Deliveries fail with either one.

Thank you.